**`DefaultVersion` in the Go SDK's `vertex` and `bedrock` packages**

`DefaultVersion` is gone from both the `vertex` and the `bedrock` package in the Anthropic Go SDK release for Claude API version `2026-10-21`. Code that refers to `vertex.DefaultVersion` or `bedrock.DefaultVersion` has to drop those references as part of the upgrade. The same release sets a minimum language version: Go 1.25 or later is required.